A mobile game studio sorts incoming bug reports with an agent, and its dashboard parses only a category and a short note from each reply. The replies end with a label line and a summary of a sentence or two, and the studio wants a cheaper run on the same model.

Tightening the final-answer instruction in the prompt is a lever that Anthropic measured. Its 20-issue triage job ran on Claude Sonnet 5 with prompt caching on and thinking at the model's default. The original instruction asked for two lines, a label and a summary. A variant asked for exactly one line holding a decision, a label and a brief reason.

The one-line answer used 39% fewer output tokens and cost 13% less per run, about $0.49 against $0.57, averaged over three runs each. The studio can rewrite its closing instruction to request one line, then check label accuracy.